`agentpolicy shrink --profile <name>` in the openshell-policy quickstart of anthropics/claude-quickstarts prints, as a diff of `policy.yaml`, the starting network grants that no session used in the window, which is 14 days by default. It refuses when the evidence has holes. A rule that is used less often than the window, such as one a monthly job depends on, looks unused to it. You keep such a rule by not applying that part of the diff.